Grouping by `model` in a Claude Enterprise Analytics API cost or usage report produces some rows with `model: null`. Such a row holds usage or cost that is not attributed to any model; code execution and some flat fees are examples. The `context_window` field on these rows can be `null` as well. Before November 1, 2026 (UTC), some of them carry `model: "no-model"` in place of `null`.